Leaving INSERT with Esc in Claude Code's vim mode stopped dragging a queued message back into the input as of 2.1.119 (April 23, 2026); a second press of Esc was the way to interrupt. Selecting text and applying operators with visual feedback had come one version earlier, in 2.1.118 on the same date, through `v` for visual mode and `V` for visual-line mode.